The Firebase plugin for Claude Code counts several Firebase services among its key capabilities. It handles user authentication management and retrieves logs from Cloud Functions. It sends notifications through Cloud Messaging, manages Remote Config templates and tracks Crashlytics issues. These capabilities are listed on its page in the Claude plugin marketplace.